# How Claude Code drives a status line script

The status line in Claude Code is a customizable bar at the bottom of the interface, filled by a shell command that you name in the `command` field of the `statusLine` setting. The contract between the two sides is small. Claude Code writes JSON session data to the script's stdin, and whatever the script prints to stdout is displayed in the bar. All of this happens locally, so the status line consumes no API tokens.

## When the script runs

The first run comes when a session starts, and resuming a session counts as a start. From then on, the script runs in response to update triggers, such as these:

- A new assistant message comes in.
- `/compact` completes.
- The permission mode is changed.
- Vim mode is toggled.
- The `command` in the `statusLine` settings is changed.
- A `refreshInterval` timer elapses, when one has been set.

## Bursts of changes

Triggers that arrive close together don't each cause a run. Claude Code debounces status line updates at 300ms: it batches rapid changes and runs the script a single time once they have stopped. One trigger is exempt from the wait. When the `command` value itself changes, Claude Code skips the debounce and runs the new command right away.